Features that have not yet joined the standard Claude API, whether experimental functionality or new model capabilities, are opened up through beta headers. Outcomes in Claude Managed Agents are at that stage. A developer who wants to send a `user.define_outcome` event, the event that gives a session a described result and a rubric to be graded against, needs the required beta header. Its exact value is `managed-agents-2026-04-01`.